QuickDesign's backend (the BFF) does not validate that a Facebook page passed to `quickdesign spy add` belongs to the brand the user wanted, so a page found by web search may be the wrong one. The QuickDesign skill therefore has Claude show the result before continuing:

```
✓ Registered "<page name>" (id=<uuid>, slug=<slug>, category=<llm-pick>)
   First ads:
   - "<ad 1 title>"
   - "<ad 2 title>"
```

If the page name or the first ads obviously don't match, Claude is to flag it immediately, since there is no `spy remove` command yet.